Knowing which output won is not enough for Kenji, who builds a data extraction skill. He wants the good and bad points in words, plus a count of the checks that each output met.

Both are in `comparison.json`, written by the blind comparator of the skill-creator skill in Anthropic's claude-plugins-official repository. For each output, A and B, `output_quality` gives a `score` with lists of `strengths` and `weaknesses`. `expectation_results` gives `passed`, `total`, `pass_rate` and `details`, whose entries have `text` and `passed`. The schema's example for output A:

```json
"output_quality": {
  "A": {
    "score": 9,
    "strengths": ["Complete solution", "Well-formatted", "All fields present"],
    "weaknesses": ["Minor style inconsistency in header"]
  }
},
"expectation_results": {
  "A": {
    "passed": 4,
    "total": 5,
    "pass_rate": 0.80,
    "details": [{"text": "Output includes name", "passed": true}]
  }
}
```

Kenji reads `weaknesses` for the written faults and `details` for individual expectations.